**How a typed plugin skill is split into hook fields in Claude Code**

Typing `/my-plugin:example-skill arg1 arg2` in Claude Code invokes a skill from a plugin, and a hook can read that line in parts. The name `my-plugin:example-skill` lands in `command_name`, the text `arg1 arg2` in `command_args`, and the whole line in `prompt`. The value `plugin` appears in `command_source` and `slash_command` in `expansion_type`. The hook event delivering this input is `UserPromptExpansion`.

```json
{
  "hook_event_name": "UserPromptExpansion",
  "expansion_type": "slash_command",
  "command_name": "my-plugin:example-skill",
  "command_args": "arg1 arg2",
  "command_source": "plugin",
  "prompt": "/my-plugin:example-skill arg1 arg2"
}
```